Getting a repository ready for Qlane, the AI QA tool that runs an app in a browser on every pull request, involves a Qlane project and a test target. The Qlane plugin for Claude covers this with a component that locates or creates the project and then builds or repairs the target. The target's variables and test credentials are typed in by the developer, on a Qlane page. The component that walks through this setup is setup-env.